**Downloads blocked and WSL sessions refused after a policy change**

If Claude Desktop on Windows starts refusing WSL sessions although machine policy has `disableWslSessions` set to `false`, a typo in another key of the machine policy can be responsible. The same typo blocks file downloads from SSH hosts, because the app handles a mistyped value as `none`. Capitalization is never the cause, since letter case doesn't matter. Check the spelling of the `remoteFileDownloads` value, which should be `limited`, `all`, or `none`. The fallback to `none` is general, while the WSL refusal is specific to Windows machine policy. The key needs version 5.1231.0 or later.